**Q: Which credit and market data vendors can Claude connect to?**

A: Anthropic's guide "Claude for the financial industry" lists MCP connectors relevant to financial services firms. An MCP connector gives Claude access to a specific data source over the Model Context Protocol, an open standard. For credit and risk data, the guide names Dun & Bradstreet, Moody's and Verisk. For market and company data, it names Daloopa, FactSet, Fiscal.ai, LSEG, MSCI, Morningstar, PitchBook, S&P Capital IQ and FMP.